**Lowercase ID, an exception, an enabled primary version**

An Anthropic organization ID written in lowercase in the key's organization label is one thing the check on a customer-managed encryption key (CMEK) depends on. A second is a working grant to Anthropic's service account, which calls for an exception if the organization policy named domain restricted sharing blocks it. The third is an enabled primary key version, because a disabled or destroyed version fails. These are the points to review when verification fails on Google Cloud KMS.